Shallower reasoning is possible on Claude Opus 5.5, Claude Sonnet 5.6 and Claude Opus 5.6, but zero reasoning is not. Consider a Go service that reformats short strings through the Claude API and has little need for deep thinking. Sending `OfDisabled` to any of these models fails with a 400, and no effort level changes that. The service should instead move down from the default of `medium` using the Anthropic Go SDK's `Effort` setting, found under `OutputConfig`.